**Q: Am I right that orders and shipping are meant to be combined in the support-desk example of single-agent-loop-kit? They looked tightly tied when I went through the traces.**

Yes. The example's answer key in anthropics/single-agent-loop-kit gives the `orders` and `shipping` subagents the verdict `merge` (then fold). The dependency is visible in `app/prompts/shipping.md`: shipping cannot work without the tracking id that orders returns. The 200 synthetic production traces show the same pattern. Shipping appears in 96 of the 200, and every time it runs, it runs right after orders, which the key records as coupling of 100%. The last piece of planted evidence is the prompts themselves, since both are a few lines long with almost no procedure.